Some repositories contain `SKILL.md` files yet lack a `.claude-plugin/plugin.json` manifest. Their skills can still be offered through a Claude Code marketplace, because the marketplace entry itself can name them. It does so with two settings, `"strict": false` and an explicit `skills` array:

```json
"strict": false,
"skills": [
  "./skill-a",
  "./skill-b",
  "./skill-c"
]
```

The anthropics/claude-plugins-official README calls plugins declared this way skill-bundle plugins.